**Q: Expensify MCP server in the Claude marketplace: three tools, correct? What are they called?**

Correct, the Expensify listing in the Claude marketplace names three tools for the Expensify MCP server, the connector that links Claude directly to a user's Expensify account. Their exact names are:

- `GetCurrentUser`
- `GetWorkspaceList`
- `Search`

Those three make up the whole tool list shown for the server. The listing describes the server's overall job as searching and analyzing Expensify data, and it says that a connected user can ask Claude about subjects such as expenses, reports, invoices and spending trends.